**Q: I came across something called tres-asc845-swap-reprice-skill. What is it for?**

It is one of the skills in the TRES Finance plugin for Claude Code, which is published in the GitHub repository anthropics/claude-plugins-community. The skill works on swap transactions recorded in TRES Finance. A swap has legs: outflows, for the asset given up, and inflows, for the asset received. When the fiat values of those legs differ, the swaps clearing account is left with a residual balance. The skill reprices the legs under ASC 845 (Nonmonetary Transactions) so that the clearing account nets to zero. It needs the TRES Finance MCP connector to read and change the data.